Dynamic Client Registration lets a Model Context Protocol (MCP) client obtain an OAuth client ID without user interaction, using RFC 7591. Its place in MCP authorization is backwards compatibility or specific requirements. The mechanism is deprecated as of protocol version `2026-07-28`, and new implementations should use Client ID Metadata Documents instead. It stays in the specification for at least twelve months after that revision's release before it becomes eligible for removal.